**Q: I just got my Claude API key and want to try something small from the terminal. How would I look up one model with curl?**

Use the Get a Model endpoint of the Claude Models API. Put your key in the shell variable `ANTHROPIC_API_KEY`, set `MODEL_ID` to a model identifier or alias (for example `claude-opus-5-5`), and run:

```bash
curl https://api.anthropic.com/v1/models/$MODEL_ID \
    -H 'anthropic-version: 2026-10-21' \
    -H "Authorization: Bearer $ANTHROPIC_API_KEY"
```

The first header sets `anthropic-version` to `2026-10-21`, and the second passes your key as a bearer token. A 200 response contains a `ModelInfo` object as JSON. This form is for the Claude API at `api.anthropic.com`; Claude Platform on AWS and Google Cloud (Anthropic managed) use different URLs and credentials.